Lovable puts each new Claude release through the same evaluation it has run from the start. The test measures how often the system hits a wall and produces an app that is broken or isn't what the user asked for. According to Anthropic's case study on the app-building company, this gate matters because Lovable's users often can't read the code themselves, so they are trusting the output to work.